# The Primary Owner's role in account deletion and member removal

In Anthropic's commercial products, several tasks around deletion and removal involve the account's Primary Owner.

The first concerns the organization as a whole. Deleting an organization's Claude for Work account (Team or Enterprise plan) or its API account is handled through Anthropic's Support team, and only a request made by the Primary Owner meets the requirement for organization-level deletion.

Individual accounts follow a broader rule. A Claude for Work, Claude for Enterprise or Console user who wants their own account deleted needs to contact the Primary Owner, an Owner, or the account manager. Here the Primary Owner is one of three possible contacts.

Data exports are the third area. When a user is removed from a Team or Enterprise organization, that user's data continues to be part of any export the Primary Owner runs. For Enterprise organizations in particular, configured custom data retention settings keep applying to the removed user's data.

The role also has a limit. Exporting is different from restoring. The Primary Owner can export a removed member's project data and chats, although custom data retention settings may have an impact on this. If the member is later added back under the same email address, however, the earlier projects and the chats associated with them cannot be restored or transferred to that member's account.